A consultant keeps two projects on one Windows laptop. He upgraded the sandbox for the first and re-ran its setup. Now the second project, pinned to an older version of Anthropic Sandbox Runtime (srt), refuses to start its sandbox and tells him to re-run the install.

The refusal is deliberate. Setup version 3 keeps write grants on project directories between sessions, and those grants were not made for the older release's token. The older release stops instead of running commands under that token.

Following its message with the older release is a downgrade. An older install does not remove the kept grants, and under its token they would let any sandboxed command write those directories. Before downgrading, he should run `windows-uninstall` with the newer release, or `srt-win acl forget --all` as each user who ran sandboxed sessions.